**What does Claude Tag need in order to see our leads and deals?**

It needs a go-to-market connection on the Slack channel where you're asking. HubSpot and Salesforce are examples of that connection type. With one in place, Claude reads CRM records like contacts, leads and deals, so you can put a question against the records themselves:

```text
@Claude which leads from last month's webinar campaign still have no owner, and how long has each been waiting?
```

If you aren't sure the channel is connected to your CRM, post `@Claude what can you access from this channel?`. An admin can add the connection when the channel lacks it.